# How to Prepare for Part 1 of the Corporate-Legal Cold-Start Interview

Part 1 of `/cold-start-interview`, the setup skill for the corporate-legal plugin in Anthropic's `anthropics/claude-for-legal` repository, collects the company profile. It is budgeted at 2 minutes and runs regardless of which practice-area modules you activated.

**1. Look for an authority document.** Claude first asks whether you have a delegation-of-authority policy, a board-approved authority matrix or a prior corporate-governance memo. You can paste the contents, share a file path, or say "no." When you share one, the skill has Claude pull out company identity, legal-team size and the escalation and authority structure, confirm what it found, and skip the matching detailed questions.

**2. Without a document, be ready to say what the company does.** The skill treats this as the single most important context, reasoning that the playbooks of a SaaS vendor, a hardware distributor and a services firm are completely different. A link is enough: the company website, the "about" page, a Wikipedia article or the latest 10-K. One sentence also works if it covers what you sell, to whom, and how (direct sales, channel, marketplace or subscription).

**3. Gather the remaining answers.** Claude asks for:

- the company name you want in outputs
- your industry
- private, public, or subsidiary of a public company
- primary jurisdiction of incorporation
- the size of the legal team
- the person or role that matters escalate to

These answers are written to `## Company profile` in the plugin config.

**4. Consider the closing offer.** If you uploaded no delegation of authority, Claude is told to offer, at the end of Part 1, to turn the escalation and authority lines it captured into a standalone delegation-of-authority note that you can share and maintain.